**Signing in to Claude Code with corporate SSO through a gateway**

A developer can use corporate single sign-on (SSO) to get into Claude Code, either from VS Code or by way of the `/login` command, when the organization hosts a cloud gateway itself. The gateway that makes this sign-in route available is the Claude apps gateway, which the organization runs on a self-hosted basis.